An office manager, Hal, has a computer that can't run virtual machines. In Claude Desktop on third-party (3P), his weekly scheduled summary never ran, and home screen messages opened ordinary chats. IT is about to update the app, and he wonders whether a backlog will fire at once.

Before Claude Desktop 20.3155.0, no tasks run on devices that can't run Claude's virtual machine. The exception is Windows devices where the problem shows only when the virtual machine fails to start; there, tasks start in every version. With Unified Claude on, a message sent from the home screen on a device like Hal's starts a Chat conversation instead.

After the update, his existing scheduled tasks start to run at their next scheduled time. The app skips the runs missed before the update and turns off any one-time task whose time has passed, so no backlog runs.